The client ID that a product uses with Claude Platform OAuth (beta) comes from its OAuth app. That app is the product's registration with Anthropic, and it is created in the Claude Console. The person who creates it is an Admin of the developer's own Claude organization. OAuth apps support features such as Linked billing, where customers pay for usage through their organization, and Signing in with Claude.